**How long Anthropic needs access to a detached S3 bucket**

Detaching your Amazon S3 bucket from its last workspace isn't the moment to cut Anthropic off. With customer-owned storage in Enterprise Frontier Safeguards (EFS), a Claude Platform beta, the bucket and Anthropic's access must both remain until Anthropic's record of the bucket, its External Storage, has been fully deleted. If deleting that record isn't possible for you, the next move is a conversation with your Anthropic account team, ahead of any access removal. The Admin API labels this period with the bucket status `draining`.